A bakery chain dropped a flour supplier, yet Claude placed an order with it. The blocking rule demanded three things together: the tool name `place_order`, a third-party type, and the supplier in a `vendor` field. This call put the supplier under a different field name.

The chain's AI security server handles tool call frames from Inference hooks (Claude Enterprise organizations only), each asking for an allow or deny verdict on Claude's tool calls. A rule that needs several values to match lets a call through as soon as one differs or is missing. A deny rule should fire on any single match. Scanning the whole `input` works however the tool is labeled:

```python
import json

def should_deny(block):
    text = json.dumps(block.get("input")).lower()
    return "millbrook flour" in text or block.get("tool_name") == "millbrook_order"
```

This Python uses `or` where the old rule used `and`, and it searches every argument instead of one named field.